**Credential kind** is the field in the **Bedrock credentials** card of Claude Desktop on 3P (third-party inference) that selects how the app authenticates for Amazon Bedrock. Its values map to the authentication approaches as follows:

- **Static API key**: bearer token
- **Interactive sign-in**: in-app AWS sign-in
- **Cloud vendor profile**: named AWS profile
- **Identity provider sign-in (OIDC)**: identity provider sign-in
- **Helper script**: credential helper

The administrator picks the value that matches the approach the organization chose.